The draft-content skill in Anthropic's marketing plugin, found in the anthropics/knowledge-work-plugins repository, gives Claude separate guidance for three social media platforms. On LinkedIn it asks for professional framing, with paragraph breaks for readability. On Twitter/X it asks for posts that are concise, punchy and within the character limit. On Instagram it asks for visual-first language, a story-driven approach and a hashtag block.